A museum's digital team packages a container for an agent that converts scanned catalog pages into structured records. The container runs as root, and a volunteer developer shrugs that Anthropic will surely reject the image if something about it is unsafe.

No such check happens. With self-hosted sandboxes on Claude Managed Agents (beta), where tools execute in an image that the customer supplies, Anthropic neither inspects nor verifies that image. Its quality and its runtime hardening belong to whoever builds it, and a supply-chain compromise inside it is not detectable from Anthropic's side.

The team should harden the container before it serves real sessions. Three recommended practices apply directly: run as a non-root user, drop the Linux capabilities that the conversion tools don't need, and make the root filesystem read-only.